Every Monday, Owen has to tell the founder of a meal-kit company how last week's TikTok advertising went. The founder wants readable sentences and an explanation for any change in the numbers.

Owen can use `tiktok-results-recap`, one of six skills in the TikTok Ads Skills by PaidSync.ai plugin listed in the Claude marketplace. The skill writes a plain TikTok Ads results recap for a week, a month or any two periods. It reports cost, conversions, cost per result and return, each set against target and against the previous period, and it describes what moved and why. The weekly option fits Owen's Monday update. When the founder asks him to compare two stretches of time that are not consecutive weeks, the same skill accepts any two periods.